A miss on the messages level of the Claude API prompt cache can come from changes that leave tool definitions unedited. Three such causes are a switch in whether images are present, a new value for `disable_parallel_tool_use`, and a new value for `tool_choice`. For conversations that need different `tool_choice` values along the way, one option to consider is placing `cache_control` breakpoints before the variation point.